Contracted token rates go into a Claude apps gateway as USD per million tokens, each one above 0 and no larger than 10000. An operator writes them as rows: `upstream` and `model` say what the row prices, while `input`, `output`, `cache_read`, `cache_write_5m`, and `cache_write_1h` carry the five rates. Gateways older than Claude Code v2.1.334 take a single `cache_write` key for cache writes. These rows live under the optional `overrides` field of the `pricing` block in `gateway.yaml`.